The long variant of Anthropic's triage job, run on Claude Sonnet 5 on August 19, 2026, used higher lever thresholds than the 20-issue job. Compaction started at 80,000 input tokens. Context editing removed at least 40,000 tokens after the prompt went past 50,000 and kept the three most recent tool uses. With no lever, cache reads made up 95% of prompt tokens. Context editing and the prune each brought the share to 85%. For the prune, it was 89% on the first request following a task boundary and 81% on all others.